The Postman connector for Claude includes five tools for Postman collections. Its Claude marketplace listing names them as `createCollection`, `updateCollection`, `deleteCollection`, `getCollection` and `getAllCollections`. Going by their names, the first three create, update and delete a collection, `getCollection` gets one collection, and `getAllCollections` gets all of them. Collections are the first group in the listing's tool list.